A tutoring chatbot and a document-review tool may want different caching behavior from the Claude Messages API. The chatbot's history lengthens with every exchange and should simply be cached as it grows, which a single top-level `cache_control` field handles; this mode is called automatic caching. The review tool's developer may instead want to pick precisely which content is cached, and does so by attaching `cache_control` to specific content blocks. Those block-level markers are explicit cache breakpoints. These are the two ways to enable prompt caching in the Messages API.